**Which database role goes where? We run migrations ourselves for self-hosted Claude Managed Agents, one role owns the tables, another is what the servers use, and startup says `could not be checked`.**

That message, like `lacks privileges`, means the servers' database role needs privileges on the new risk detection tables. The two roles have separate jobs in the fix. The servers' role is the value of `CMA_STORE__MIGRATE_GRANT_TO`. The role that owns the tables is the one you run `cma-server migrate` as.

```bash
# Run as the role that owns the tables.
# Replace SERVERS_ROLE with the servers' database role.
CMA_STORE__MIGRATE_GRANT_TO=SERVERS_ROLE cma-server migrate
```

Restart the servers afterward. These steps are for running the command yourself. On Kubernetes, the fix is setting `migrate.grantTo` in the values file and applying the change.